When a newest-first read of a very large local session stops at a 400 in the Claude Compliance API, sending the same request again will not clear it, since the page is too large to read. Begin again at the start of the session in oldest-first order by dropping both `order` and `page`, and continue with each response's `next_page`. If that direction also hits the 400, which is rare, give Anthropic support the `request-id` response header. The setting that triggers this failure far more often is `order=desc` on `GET /v1/compliance/apps/sessions/local/{local_session_id}/messages`.